Under HIPAA readiness, the text editor tool has the status Eligible. The status applies to the `/v1/messages` endpoint of the Messages API when a request includes the tool, which Claude uses to view, create and edit text files. HIPAA readiness is tracked separately from zero data retention, for which the tool is also eligible, subject there to restrictions on Covered Models.